**I printed CA fingerprints for everything currently running on the MCP tunnel we'd connected to by mistake (Claude Enterprise). Nothing matches ours. Good to revoke?**

Not yet, because running installs are only part of the list. The certificate authority (CA) fingerprint comparison after a wrong tunnel domain or ID covers the install you corrected plus the wrong tunnel's installs, and that includes the stopped ones. Print the fingerprint for each, using that install's own name. If any install there, stopped or running, prints the same fingerprint as yours, keep the CA on the wrong tunnel. When the full list shows no match, an Owner can revoke it on that tunnel's page. Revocation fails requests immediately on any install still using the CA.